**Finding out which resources a beta session has, in Go**

To see the resources on a beta session, a Go client reads the collection at /v1/sessions/{session_id}/resources with a GET request. Results arrive as a cursor page, `*pagination.PageCursor`, holding elements of type `anthropic.BetaManagedAgentsSessionResourceUnion`. The caller identifies the session by ID and supplies an `anthropic.BetaSessionResourceListParams` value. The Anthropic Go SDK (anthropic-sdk-go) wraps all of this in the method `client.Beta.Sessions.Resources.List`.

```go
client.Beta.Sessions.Resources.List(ctx context.Context, sessionID string, params anthropic.BetaSessionResourceListParams) (*pagination.PageCursor[anthropic.BetaManagedAgentsSessionResourceUnion], error)
```